**Q: How is a report from the Marketing plugin's `/performance-report` command laid out?**

The performance-report skill in Anthropic's knowledge-work-plugins repository defines a numbered structure. Its first seven sections come in this order:

1. Executive Summary
2. Key Metrics Dashboard
3. Trend Analysis
4. What Worked
5. What Needs Improvement
6. Insights and Observations
7. Recommendations

The report therefore opens with a short overview and a table of numbers, moves through trends, wins and weak performers, and then reaches prioritized actions. An eighth section, Next Period Focus, follows Recommendations with the top 3 priorities, tests to run and targets for key metrics.